**Q: Do I need to be an Owner to delete a Claude Tag routine?**

Not necessarily. A routine is a scheduled or run-once task set up in a Slack channel or direct message. An Owner can delete a channel's routine from the **Scheduled work** tab. The other route is to ask Claude to delete the routine in the channel or direct message where it was set up.

Either way, the routine and the sessions it ran are deleted, and Claude keeps responding as before. Pausing a routine on the **Scheduled work** tab, or disabling it from the channel, is not the same thing, because the routine stays on record.